ES256 is the only signing algorithm used for identity tokens in Claude Tag's Federated agent access. A verifier, meaning the system that checks a token Claude presents (a gateway, for example), therefore has to validate ES256 signatures. The token carries a set of claims, and verifiers must ignore any claim they don't recognize instead of treating it as an error.